Photographers who subscribe to a client-gallery assistant each have their own key for an online photo host. The prototype was wired to the developer's personal key, so it could act only on her account. She now wants every agent run to sign in as the photographer who started it.

Claude Managed Agents has a feature for this: vaults. Vaults handle authentication with per-user credentials, and the developer registers those credentials when creating sessions. A session opened for one photographer is created with that photographer's credentials, and a session for another subscriber is created with theirs.

The change therefore belongs in the code that creates sessions. The topic to look up is "Authenticate with vaults". The Managed Agents API is in beta, under the header `managed-agents-2026-04-01`.